**My submit script exits right after sending a Claude batch, and a different process picks it up later. What do I have to save so the second process can find it?**

Save the batch's `id`. In the TypeScript SDK for the Claude Message Batches API, `create` resolves to a batch object, not to Claude's replies, so at that point there is no output to store. The `id` on that object is the argument that `retrieve`, `results` and `cancel` all take. The same object has `processing_status`, which reports the batch's current state.

```typescript
const messageBatch = await client.messages.batches.create({ requests });

console.log(`Batch ID: ${messageBatch.id}`);
console.log(`Status: ${messageBatch.processing_status}`);
```

Here `client` is a `new Anthropic()` instance and `requests` is your array of `custom_id` and `params` entries.